**Q: I'm new to the TypeScript Agent SDK and looked through the `query()` options for something like `timeout`. How do I control how long it waits on a slow API call?**

In the TypeScript Agent SDK (`@anthropic-ai/claude-agent-sdk`), API timeouts and stall detection are set with environment variables. The Claude Code CLI subprocess reads them, and you hand them over through the `env` option of `query()`, with each value written as a string:

```typescript
import { query } from "@anthropic-ai/claude-agent-sdk";

const result = query({
  prompt: "Analyze this code",
  options: {
    env: {
      ...process.env,
      API_TIMEOUT_MS: "120000",
      CLAUDE_CODE_MAX_RETRIES: "2",
      CLAUDE_ASYNC_AGENT_STALL_TIMEOUT_MS: "120000",
    },
  },
});
```

This example allows each request attempt 120,000 milliseconds to receive response headers, limits API retries to two, and sets the stall watchdog for subagents to 120,000 milliseconds. The `...process.env` line copies your existing environment variables in alongside the three overrides.